A board-game rules bot resends an 80-page rulebook with every question. Its developer wants that repeated text reused, plus a way to compare one request with the next.

Prompt caching on the Claude Messages API (`/v1/messages`) handles the reuse. It stores no prompts or outputs. Only KV cache representations and cryptographic hashes are held, in memory, for the cache's time to live (TTL), and they are promptly deleted after expiry. It is fully eligible for zero data retention (Legacy ZDR and the beta EFS ZDR) and for HIPAA readiness.

Cache diagnostics, requested with `diagnostics`, handles the comparison. It stores no prompts or outputs either, but it briefly retains a fingerprint of cryptographic hashes and token-count estimates to compare against the next request. Its ZDR status is therefore "Yes (qualified)", meaning that a bounded technical artifact is kept briefly, and it is not HIPAA eligible.